Which rule, which organization and which token: the Anthropic SDK must know all three before it performs a Workload Identity Federation exchange of a JWT for an Anthropic access token. Without an active profile, those answers come from the environment, and a gap in any one makes the SDK report missing credentials where you expected an exchange. The rule comes from `ANTHROPIC_FEDERATION_RULE_ID`, the organization from `ANTHROPIC_ORGANIZATION_ID`, and the token from either `ANTHROPIC_IDENTITY_TOKEN` or `ANTHROPIC_IDENTITY_TOKEN_FILE`. Configuring a profile is the alternative to setting the three variables.